Midway through translating a large codebase, Tomás has to stop for the weekend. On Monday he needs to know which files are finished and which are still waiting.

The Claude Code Migration Kit settles this without any bookkeeping on his part, because its Step 3 translation queue is mechanical. The queue is every manifest entry that has no output file on disk yet, and `scripts/queue_runner.mjs` handles it. Since the queue is defined by what exists on disk, Tomás resumes by invoking it again.

The manifest is `migration/manifest.tsv`, and it is not created in Step 3. It is an output of Step 1: the closing action of prompt 01 generates it with `scripts/make_manifest.py`, taking its order from the dependency map, the script-built map that orders the work.